The object form of `model` lets an agent in Claude Managed Agents (beta) carry settings next to its model ID:

```json
{"id": "claude-opus-5-6", "speed": "standard", "effort": "high", "inference_geo": "global"}
```

Here `id` picks the Claude model, while `speed`, `effort` and `inference_geo` adjust how it runs. A bare ID string such as `"claude-opus-5-6"` is accepted too. In one form or the other `model` must be present, and so must `name`, the agent's human-readable name. No other agent field is required.